**Feedback data and connectors in Claude**

Feedback data is what Anthropic stores when a user of a consumer Claude product, such as Free, Pro or Max, submits feedback with the thumbs up/down button. It consists of the related conversation but does not include raw content from connectors, a group that covers Google Drive as well as remote and local MCP servers. Connector data may still end up in the feedback if it was directly copied into the conversation with Claude.